Priya signs in to Claude Code with her Claude subscription. A colleague told her that `Ctrl+X =` makes Claude put more effort into a task, but on her v2.1.315 install the keys do nothing.

Her version explains it. Claude Code's effort keyboard shortcuts move the effort level (how Claude trades token spend against capability) up or down one step for the session. For anyone connecting with a Claude subscription or an Anthropic API key, they need Claude Code v2.1.311 or later, and the session must be one that fetches feature flags. The `Ctrl+X =` and `Ctrl+X -` pair has a higher minimum of v2.1.323.

On v2.1.315, Priya meets the version requirement for `Shift+Up` and `Shift+Down` but not for the `Ctrl+X` keys. She can move to v2.1.323 or later, or pick a level with `/effort` in the meantime.